**Q: Where does `speed` go if my Claude API request has `fallbacks: "default"`?**

A: There is no per-fallback place for it. With `fallbacks: "default"` in server-side fallback, no entry can set `speed`. Each fallback attempt follows the general rule instead: it runs at fast speed if the request sets `speed: "fast"` and you have fast mode on that model, and at standard speed otherwise or when that model's fast mode rate limit is reached.

To control the speed of fallback attempts, replace `"default"` with models that you name yourself, and set `speed` on each entry that needs it. For example, this entry always runs at standard speed:

```python
{"model": "claude-opus-4-8", "speed": "standard"}
```